**`budget_reached` in Claude Managed Agents**

`budget_reached` is a `stop_reason` value that can appear on a `session.status_idle` event in Claude Managed Agents. A client reading the session's event stream should break out of its loop when this value arrives, as it does for any `stop_reason` other than `requires_action`. The state is not terminal, however. The session resumes only when its budget is changed or removed.